Strict schema validation that rejects anything unfamiliar will break an AI security server when Anthropic extends the protocol. A frame might one day carry an extra field, a new `metadata` key, an unseen `source.application` value, a content block of a new `type`, or a message with a `role` beyond `user` and `assistant`. Skip these and still return a verdict. Don't extend that skipping to the arguments in a tool's `input`, which are not protocol fields and need scanning. These are forward compatibility rules of Inference hooks, a feature only Claude Enterprise organizations have.